`method:`, `path:`, `query:`, `headers:` and `body:` are the keyword arguments given to `anthropic.request`, the Anthropic Ruby SDK's way of calling undocumented endpoints. A request made this way still benefits from authentication, retries and similar client features.

```ruby
anthropic = Anthropic::Client.new
response = anthropic.request(
  method: :post,
  path: '/undocumented/endpoint',
  query: {"dog": "woof"},
  headers: {"useful-header": "interesting-value"},
  body: {"hello": "world"}
)
```

The HTTP method is written as a symbol here (`:post`) and the path as a string.